**From voice notes and transcripts to social media drafts**

Ideas, docs, voice notes, and meeting transcripts can all become drafts of social media content when a user asks Claude to convert them. The same setup lets the user request tweets, threads, and posts, followed by cross-posting on each platform. Both requests depend on having a particular scheduler connected, and both appear among the "Ask Claude to" items on the Claude marketplace listing for Typefully.